Recovering from a mistaken edit takes a copy of the file made before the change. An application that lets Claude modify files should therefore copy each one ahead of the edit, particularly when the code is important or in production, and should place those copies somewhere outside every directory Claude can edit. Creating backups in this way is an implementation best practice for the text editor tool, `str_replace_based_edit_tool`, in the Claude API.